# How to fetch every skill from the Claude API with curl

A single request to List Skills (`GET /v1/skills`) returns one page. Collecting the full list means following a pagination token, which is a string that points to the next page.

**Step 1: request the first page.** Authenticate with your API key as a bearer token:

```bash
curl https://api.anthropic.com/v1/skills \
    -H 'anthropic-version: 2026-10-21' \
    -H "Authorization: Bearer $ANTHROPIC_API_KEY"
```

**Step 2: read the two response fields.** The body holds `data`, an array of Skill objects, and `next_page`, which is either a string token or `null`.

**Step 3: continue while a token exists.** When `next_page` is a string, send it back in the optional `page` query parameter. Here the shell variable `NEXT_PAGE` holds the value copied from the previous response:

```bash
curl -G https://api.anthropic.com/v1/skills \
    --data-urlencode "page=$NEXT_PAGE" \
    -H 'anthropic-version: 2026-10-21' \
    -H "Authorization: Bearer $ANTHROPIC_API_KEY"
```

**Step 4: stop at `null`.** A `next_page` of `null` means that no more results are available.

**Step 5 (optional): take bigger pages.** The request in step 1 sets no `limit`, so the default page size of 20 applies. Adding `?limit=1000` asks for the largest page allowed, and `limit=1` is the smallest. A large `limit` reduces the number of calls, but the loop should still check `next_page`, because that field is what reports whether results remain.